Sipho, a frontend developer at an online retailer, wants to group Claude security results into tabs so that each team sees its own area. He began by guessing categories from keywords in the control names.

The Compliance API's security posture endpoint, `GET /v1/compliance/organizations/{organization_id}/security_posture`, already gives each control a `section`. Its values are `capabilities`, `chats_desktop_mdm`, `claude_code_admin_console`, `claude_code_managed_settings`, `connectors_integrations`, `cowork_admin_console`, `cowork_desktop_mdm`, `data_privacy`, `healthy_adoption` and `identity_access`. The two ending in `_mdm` cover desktop device management for Chats and for Cowork.

More values can be added, and an unknown one should be treated as a section of its own. Grouping by whatever value arrives handles that case. In JavaScript, with `posture` holding the parsed response:

```javascript
const tabs = {};
for (const c of posture.controls) {
  (tabs[c.section] ??= []).push(c);
}
```